One contracting officer on a Windows laptop reports that Claude can't read the Word documents he attaches, while his teammates have no such problem. The desktop administrator wants an ordered list of checks.

For Chat in Claude Desktop connected to Claude for Government, the same steps cover Word, Excel, and PowerPoint files that won't open and very large PDFs that Claude can't work with:

1. Update the app.
2. Have a tenant administrator or organization owner look up the user in **Compare config across levels**.
3. Confirm there that **Claude Desktop home** isn't **Chat only**, and that **Advanced file analysis in Chat** and **Shell commands** are both on.

Because this is a Windows device, the administrator also checks that the officer is running Claude Desktop installed from the `.msix` package, that the laptop has the latest Windows update, and that it meets the Cowork virtualization requirements.